Keep it and move it, or delete it: those are the options for a standalone `user` message of text or an image that directly precedes an async tool's late result in a Claude Messages API request. A late result is a later `tool_result` for a call first answered with `status: "running"`. A new instruction such as "also check the logs" can be placed after the results, while a disposable note such as "update follows" can be removed. Because the API merges consecutive `user` messages, leaving it in front returns the 400 error `` `tool_result` blocks must come before other content ``.